A release engineer at a small software company wants a later step in her workflow to post a summary after a plugin marketplace is checked. She needs to know what changed, whether the check succeeded and where the written report landed.

The `validate-plugins` action, a GitHub composite action in the `anthropics/claude-plugins-community` repository that validates Claude plugin marketplaces, gives her this through five outputs:

- `changed-entries` is a JSON array of entry names.
- `changed-external` is a JSON array of `{name, source, strict}` objects.
- `changed-folders` is a JSON array of folder paths.
- `result` is either `pass` or `fail`.
- `report-path` is the path to the markdown report.

She reads `result` for the verdict, opens the file at `report-path` for the details, and parses the three `changed-` outputs as JSON.